An email from Anthropic tells Priyanka, a wedding photographer, that a device used the gallery-site password she stored with Claude. She has been editing offline all week and can't match the notice to anything she did.

For unrecognized activity on Claude's saved logins (beta, rolling out gradually on Pro, Max, and Ultra plans in the US), there are three steps:

1. Go to Settings > Account and select "Log out of all devices." Claude then asks before using any login set to "Always allow," the mode that normally lets it sign in without asking.
2. Remove the login under Settings > Capabilities > Saved logins. This deletes the password, site, and username and can't be undone.
3. Change the password on the gallery site itself.

Removing the login doesn't sign Claude out of a site where it's already signed in.